**Don't hard-code which model answers next**

After a fallback, an application can't assume that the following turns all come from the fallback model. The direct route lapses about 1 hour after the last request it served, doesn't extend beyond one workspace, and may give way to the requested model at any moment. Reading the top-level `model` field on each Claude API response shows who answered, and both outcomes need handling. These are the limits of sticky routing in server-side fallback (beta).